**Why build a whole skill just for status updates in a law clinic?**

The `status` skill in Anthropic's legal-clinic plugin (repository anthropics/claude-for-legal) states its own rationale: clinics generate enormous numbers of status updates, and those updates go to clients, professors, co-counsel and courts. One case with one set of facts therefore has to become completely different documents depending on who reads it. A client needs plain language, while a judge needs a formal report. The skill exists to take the case notes and turn them into the right summary for the right reader.